**Q: How is the overall Brand Voice confidence number computed?**

It is a weighted average of the section scores. The Brand Voice plugin (Tribe AI, for Claude Cowork) converts each rating to a number, with High = 1.0, Medium = 0.6 and Low = 0.3, and weights the sections as Voice Attributes 30%, Messaging Framework 25%, Tone Matrix 20%, Terminology 15% and Language Patterns 10%. Its worked example runs as follows:

- Voice Attributes: High (1.0 x 0.30 = 0.30)
- Messaging: Medium (0.6 x 0.25 = 0.15)
- Tone: Medium (0.6 x 0.20 = 0.12)
- Terminology: High (1.0 x 0.15 = 0.15)
- Language: Low (0.3 x 0.10 = 0.03)

These add up to an overall score of 0.75.